**Network paths in Claude Code**

A network path, in Claude Code's permission system, is a path that can reach another computer. On Windows this means a UNC path such as `\\server\share\file`. On macOS and Linux it means a `/net` automount path such as `/net/fileserver/notes.txt`. When Claude's file-reading tools, such as Read, Grep, and Glob, read from such a path, the read gets its own permission check. The reason is that looking up the path can contact the host it names, and on Windows that contact can send the host your credentials.